An energy-audit assistant handles long conversations about a building and reads uploaded utility charts. To keep sessions manageable, its own code asks Claude Fable 5.1 to condense older messages, a practice called client-side compaction. Afterward, the agreed budget ceiling and the decision to keep the old boiler vanish from the summary. Separately, answers about a crowded usage chart overlook the small labels.

Two different fixes apply. For compaction, tell Claude Fable 5.1 what to preserve: state in the summarizing prompt that constraints, decisions and exact details, such as the budget figure, must be kept. For charts and dense images, give the model tools to crop and zoom, so it can inspect a small region closely when its answers miss detail.